**How to test permission relay in a Claude Code channel with three terminals**

Permission relay lets a channel, an MCP server that pushes events into a Claude Code session, forward tool approval prompts so that you can answer them remotely. Channels are in research preview, and Team and Enterprise organizations must enable them explicitly. These steps use the example server `webhook.ts`, registered as `webhook` in `.mcp.json` and listening on port 8788.

**Terminal 1: start Claude Code.** The development flag makes Claude Code spawn `webhook.ts`:

```bash
claude --dangerously-load-development-channels server:webhook
```

Once the session is open, press `Shift+Tab` until the status bar reads `⏸ manual mode on`. Auto mode defeats the test: its classifier would decide the `reply` call, so there would be no dialog for the remote side to answer.

**Terminal 2: watch the outbound stream.** Replies and permission prompts show up here as they fire:

```bash
curl -N localhost:8788/events
```

**Terminal 3: send a message.** The `X-Sender: dev` header passes the server's sender allowlist:

```bash
curl -d "list the files in this directory" -H "X-Sender: dev" localhost:8788
```

Claude lists the files with no approval step, because listing is read-only. The dialog comes when Claude calls the `reply` tool to return its answer. It opens in terminal 1 first, and a moment later terminal 2 shows the prompt for `mcp__webhook__reply` with a five-letter ID.

**Approve from terminal 3,** putting that ID in place of `<id>`:

```bash
curl -d "yes <id>" -H "X-Sender: dev" localhost:8788
```

The dialog in terminal 1 closes, the `reply` tool runs, and Claude's answer arrives in terminal 2.